Phone-only prospects can still be reached in one of two ways without an email being drafted for them. The owner can take a call script that keeps the same opener and the same reason for getting in touch, written to be spoken aloud, or the contacts can go back to lead-finder so an address is searched for first. Claude lays out both and lets the owner pick, as directed by outreach-composer, a skill in Anthropic's Small Business plugin.